The operations manager of a small travel agency is watching his budget. Most booking questions are routine, but a few unusual ones defeat a basic assistant, and he doesn't want to pay for heavy machinery on every request.

In Anthropic's Building Effective AI Agents guide, the hybrid pattern for this is "single agents with multi-agent escalation." Simple agents handle routine tasks. When they encounter edge cases, they automatically trigger a sophisticated multi-agent system, in which several agents work on the problem.

The guide says this optimizes costs while maintaining capability for complex scenarios. Cost matters here because the guide also estimates that multi-agent systems use roughly 10-15x more tokens than single agents. For the manager, everyday questions would stay with the simple agent, and only the unusual cases would reach the larger system.